**Seeing all the domains on a Claude Tag bundle**

*We have a Claude Tag bundle that a few people have edited over time, and I want a script that shows which domains it has now. Which call in the Anthropic TypeScript SDK should I use, and what type do I get?*

Use `list` in the beta `bundles.domains` namespace, with the bundle's ID as the first argument. Here `client` is your SDK client, `bundleID` names the bundle, and `params` holds the request parameters:

```ts
const page = await client.beta.organization.claudeTag.bundles.domains.list(
  bundleID,
  { ...params },
);
```

The request is GET /v1/organizations/claude_tag/bundles/{bundle_id}/domains. Its return type is `BetaClaudeTagBundleDomainsPageCursor`, which differs from the single `BetaClaudeTagBundleDomain` that `retrieve` returns for one domain.